Programmatic Tool Calling (PTC) on the Claude API helps with third-party APIs and tools that a developer is not able to modify directly. Claude writes code that is invoked in the Code Execution environment, and that code calls the tools, which can reduce how much context they use. The Claude Cookbook PTC tutorial of November 24, 2025 models this situation with a mock team expense management API, built to require multiple invocations and to return large results.